**Q: My eval runner caps concurrency with a semaphore and parses results after each Claude API response. Does waiting for a slot count as latency? And the parsing?**

Neither belongs in model latency. Time spent queued behind the semaphore is local waiting in your runner, and post-processing happens in your code after the response arrives. Both describe the rig around the model. Start the clock once the worker has its slot and sends the request that succeeds, and stop it before post-processing begins. You can still store total wall-clock time per case if you find it useful, as long as it sits in its own field apart from the model-latency column.